**Why a proxy setup asks for Google Cloud details**

A research institute's proxy passes requests straight through to Google Cloud without changing them. Its operator, Farid, is surprised to be asked for his project and region, since the Office assistant connects to his proxy rather than to Google.

The request comes from the setup wizard of Anthropic's claude-for-msft-365-install plugin. When the Claude Office add-in uses a gateway with `gateway_api_format` set to `vertex`, the gateway is a thin proxy that preserves Vertex's wire format (`…:rawPredict`). The add-in constructs the URL itself, and the project and region are path segments in that URL.

Alongside `gateway_url` and `gateway_token`, the wizard therefore captures:

- `gcp_project_id`, the organization's GCP project
- `gcp_region`, typically `us-east5`

Farid also points `gateway_url` at the pass-through path, such as one ending in `/vertex_ai/v1`. The `vertex` value is meant only for such thin proxies, and gateways almost always expose Anthropic's `/v1/messages` API instead.